The **Auto mode** tab of the `/permissions` dialog in the Claude Code CLI is a place to fix a denial by the auto mode classifier. From it you can add an `autoMode.environment` entry for a trusted destination or an `allow` rule for a command, without opening a settings file. Claude Code saves each change to `~/.claude/settings.json`. The tab appears only when auto mode is available to the session, and the desktop app's `/permissions` doesn't have it.